**FUSE mount versus interval sync for memory stores**

The live FUSE mount is the mechanism that `cloud` environments in Claude Managed Agents (beta) use for memory: Anthropic mounts each `memory_store` resource at `/mnt/memory/<name>/`. A `self_hosted` environment has no such mount. There, the SDK's `EnvironmentWorker` (Python, TypeScript or Go) downloads each store into `/mnt/memory/<store-name>/` and syncs that copy on an interval. The directory layout looks alike in both cases, while the delivery method differs.